**Q: Claude Enterprise smart report: what inputs do I choose?**

You make three selections to set up a smart report, which is the Claude Enterprise feature that shows what a team gets done with Claude and what it costs. First, pick the team. Second, set a date range. Third, choose which products to include. Once those are set, Claude reads a sample of that team's transcripts and groups the work into workstreams. One limit affects the product choice: when an organization has zero data retention for Claude Code, its reports can cover chat and Cowork but can't cover Claude Code.